**Worked example: reading the sources note in a close packet**

Anthropic's Small Business plugin includes a skill called month-end-prep, which produces a close packet summarizing a business's reconciled month. Because that packet gets forwarded to accountants and lenders, the skill requires it to say what it was built from and what wasn't available. The skill gives this example of such a note:

```
Reconciled: Xero (ledger: bills, invoices, and bank transactions), Shopify
(settlements), PayPal, Ramp (cards).
Not available: Stripe — auth expired Jul 24. Stripe activity is not included
in this close.
```

The first part, beginning "Reconciled:", lists the systems used in the close. Several carry a role in parentheses: Xero is the ledger, Shopify supplies settlements, and Ramp supplies cards. The Xero entry goes further and lists bills, invoices and bank transactions. This follows the skill's instruction to name the ledger and, where its register was assembled from parts, to say which parts.

The second part, beginning "Not available:", covers what is missing. It names the absent source (Stripe), gives the reason (the authorization expired on Jul 24), and states plainly that Stripe activity is not included in this close.

According to the skill, this second line protects the business owner. Its reasoning is that "A close packet that silently omits a processor is worse than one that says it did." An accountant or lender reading the example above learns directly that the Stripe activity is left out.